To control how often Claude Code refreshes its generated OpenTelemetry export headers, set the environment variable `CLAUDE_CODE_OTEL_HEADERS_HELPER_DEBOUNCE_MS`. The command being refreshed is given as a string, which may be a path to an executable or a shell command line. User, project, local, and managed settings files all accept it, and nothing is configured until you add it. That string is the value of `otelHeadersHelper`, which covers `http/protobuf` and `http/json` exports:

```json
{
  "otelHeadersHelper": "/bin/generate_otel_headers.sh"
}
```